An operations developer at a hotel chain keeps a spreadsheet of websites that Claude should or shouldn't reach, and wants a nightly job to sync it. The Claude Tag API (beta, Claude Enterprise organizations only) covers each step with endpoints for a Bundle's domain entries, its allow and block rules. All of them sit under `https://api.anthropic.com/v1/organizations/claude_tag/bundles/{bundle_id}`.

The job starts with `GET /domains`, which returns the Bundle's entries as a paginated list. For a new spreadsheet row it sends `POST /domains`, which adds an entry and returns it. `GET /domains/{domain_id}` fetches a single entry for comparison. A changed row calls for `POST /domains/{domain_id}`, which updates the entry and returns it. For a removed row, `DELETE /domains/{domain_id}` deletes the entry, and the response carries its ID in `bundle_domain_id`.